**Q: My Claude Code mod asks the user a question with `$.ui.ask`. I assume I stub `ui.ask` to fake the answer in a test?**

A: Use a `tool.call` stub instead. A stub is a hook that answers in Claude Code's place under `claude plugin test`, and the question reaches this one as a call to the `AskUserQuestion` tool. The stub returns a `result` whose `answers` object is keyed by the question's text:

```typescript
on('tool.call', ($, e) => ({ result: { answers: { [e.questions[0].question]: 'Run it' } } }))
```

If your mod passes on other tool calls, the same stub receives those too, so check `e.tool` first:

```typescript
on('tool.call', ($, e) =>
  e.tool === 'AskUserQuestion'
    ? { result: { answers: { [e.questions[0].question]: 'Run it' } } }
    : { result: 'ok' })
```